Before the sales team adopts a meeting-notes add-on for Claude, Dmitri, their operations lead, wants a precise inventory of what it can call. A rep has asked whether it can look up a person or pull a full transcript, and he would like to answer with specifics.

The Fathom plugin's listing in the Claude marketplace names seven tools:

```
get_identity
list_teams
list_meetings
get_meeting_summary
get_meeting_transcript
find_person
search_meetings
```

Four of them carry "meeting" in their names: `list_meetings`, `search_meetings`, `get_meeting_summary` and `get_meeting_transcript`. The other three are `get_identity`, `list_teams` and `find_person`. For the rep's question, Dmitri can point to `find_person` and `get_meeting_transcript`, both of which appear among the tools that the Fathom plugin provides.